In Python, `append_messages()` called inside the loop tells the Claude SDK tool runner (beta) that you're managing history, so its automatic append is skipped for that iteration. Pass it the assistant message, the tool result from `generate_tool_call_response()`, and any follow-up. Messages that didn't stop with `tool_use` are passed over with state untouched, so the loop can exit.

```python
for message in runner:
    if message.stop_reason != "tool_use":
        continue
    tool_response = runner.generate_tool_call_response()
    if tool_response is not None:
        runner.append_messages(
            message,
            tool_response,
            {"role": "user", "content": "Please be concise."},
        )
```